# Memo to a product owner: turns that ran without Claude's earlier reasoning

**Subject:** a routing decision for the trip-planning assistant

Our assistant runs on Claude Fable 5.1 through the Claude API and sends short follow-ups to an older Claude model. It uses preserved thinking, meaning that earlier `thinking` blocks are replayed so their reasoning carries forward. The older model cannot read Fable 5.1's blocks, and the API drops them on its turns.

**What the report shows.** Those turns carry `model_binding_mismatch` entries. The preserved-thinking probe tallies them as `model_drops=N` for each turn and `model_drop_turns` for each conversation. Neither number enters the count of prefix breaks, which are failures caused by changing earlier conversation content. Our request-comparison script, `prefix_diff.py`, labels the same spot `model_switch=A->B` and does not call it a MISMATCH. We list the affected conversations and turns under "reasoning lost by routing". No harness bug is involved.

**Your two options.**

1. If those follow-ups need the reasoning, a conversation stays on Fable 5.1, and we pick a different model only when a new conversation starts.
2. If those follow-ups need the older model, we accept that they run without Fable 5.1's reasoning.

**An option we rejected.** An engineer proposed deleting thinking blocks before each switch, or rebuilding the history from what each model was shown, to clear the entries. That would turn a routing effect into an edit. The reasoning would be gone for good, including when the conversation came back to Fable 5.1. The diff would show removed blocks, with the pattern `predecessor_missing` for blocks cut from the middle. We are leaving the history alone and need only your choice between options 1 and 2.